**Decision guide: which beta header does this Claude Platform request need?**

Some Claude Platform features are switched on by a value in the `anthropic-beta` header, and others need none. Three features from the July 2026 release notes show how the answer varies.

**Are you sending mid-conversation system messages?** Send no beta header. According to the July 15, 2026 note, which corrected earlier availability statements, the feature is available on Claude Fable 5, Claude Mythos 5 and Claude Opus 4.8, on the Claude API, Claude in Amazon Bedrock, and Claude Models on Google Cloud (Google managed).

**Are you managing people in a Claude Enterprise (claude.ai) organization through the Admin API?** This capability entered beta for all Claude Enterprise organizations on July 14, 2026, and the header depends on the operation.

- Listing members, finding one by email address, changing a role, removing a member, and sending or withdrawing invites all take no beta header.
- Managing groups and their membership, or reading custom roles, requires this header:

```
anthropic-beta: ce-user-management-2026-07-13
```

**Are you calling a Claude Managed Agents memory store endpoint?** Use `agent-memory-2026-07-22`. It replaces `managed-agents-2026-04-01` on those endpoints, and the API returns a 400 error when the two arrive together.

**Does your SDK already handle the memory header?** These releases send the new value on all memory store calls: CLI 1.16.0, C# 12.35.0, Go 1.56.0, Java 2.48.0, PHP 0.36.0, Python 0.116.0, Ruby 1.55.0 and TypeScript 0.110.0. Code that passes `betas` explicitly on memory store calls still needs an edit: change `managed-agents-2026-04-01` to `agent-memory-2026-07-22` without appending a second value.